Asset Balances - Archives (`ARCHIVED_BALANCES`) is a TRES Finance report built on balance snapshots. The tres-report-analyzer playbook for Claude Code has Claude take the total fiat value at the snapshot date and the top holdings from the summary tabs. From raw_data, Claude reports the date range of the snapshots, the assets that grew or declined most between the earliest and latest snapshot, any assets that appeared or disappeared between snapshots, and the count of discrepancies between Historical and Running balances.